# Worked example: which file reads survive tool-result clearing?

Tool-result clearing is a Claude API context management feature that replaces tool results older than the last `keep` tool uses with placeholders. The Python notebook on context engineering in the Claude Cookbook includes a helper, `show_cleared_reads(result, keep)`, which rebuilds the order of tool uses to list the file reads that were dropped.

Suppose a research agent runs with `keep` equal to 3 and makes these calls:

| Turn | Tool use |
|---|---|
| 1 | `read_file` celegans_review.md |
| 1 | `read_file` drosophila_review.md |
| 1 | `read_file` yeast_review.md |
| 1 | `read_file` killifish_review.md |
| 2 | `record_finding` |
| 3 | `read_file` mouse_review.md |
| 3 | `read_file` zebrafish_review.md |

**Detecting the event.** On turn 4, `response.context_management.applied_edits` contains an edit. The agent loop reads `cleared_tool_uses` (how many tool results were cleared) and `cleared_input_tokens` (how many tokens were freed) through `getattr(edit, ..., None)` and logs a clearing event for that turn.

**Finding the boundary.** The helper takes the seven tool uses that precede turn 4 and treats the final three as survivors: `record_finding` and the mouse and zebrafish reads. It counts tool uses of every kind, so the note occupies one of the three places. The four reads from turn 1 fall outside the window and are reported as no longer in context.

**Empty cases.** With no file reads, the helper prints "No file reads in this session." With no clearing events, it prints "Clearing never fired; all file reads remain in context."

**Limitation.** Only the boundary of the last clearing event is considered. In a session where clearing fires more than once, a file that was cleared and later read again may be misclassified.